**Q: I'm building a tool that uploads background images for Zoom Rooms, edits them and removes them. Which scopes does each step take?**

Each step has its own scope in the granular scopes reference of the Zoom plugin for Claude (anthropics/knowledge-work-plugins). The three background image library content endpoints map as follows:

| Endpoint | Scope |
|---|---|
| Add Zoom Rooms background image library content | `zoom_rooms:write:background_library_content:admin` |
| Update Zoom Rooms background image library content | `zoom_rooms:update:background_library_content:admin` |
| Delete Zoom Rooms Background Image Library Content | `zoom_rooms:delete:background_library_content:admin` |

The `write` scope is mapped only to adding content, so updates and deletions are listed under the `update` and `delete` scopes. None of the three has a `:master` entry.